# Questions and Answers: How Cox Communications Weighs AI Cost Against Value

The answers below draw on Anthropic's June 29, 2026 case study of Cox Communications, a US broadband provider that uses Claude across its B2B marketing and sales.

**Does Cox use one Claude model for everything?**
No. To keep costs down, it matches the model to the task. Retrieval and summarization go to Haiku, the heaviest reasoning goes to Opus, and Sonnet sits between the two.

**How did Cox keep control once employees outside engineering started building?**
After Cox made Claude Code available to its wider workforce, about 2,500 people adopted it, and over half of them worked in non-technical roles. They built agents of their own, apart from the enterprise systems developed with Accenture. Cox governed this citizen development with guardrails and with open visibility into usage and spend, which was how it avoided letting the work become shadow IT.

**What return did the company see?**
Cox reported a 7x return on its first year of AI investment. President Mark Greatrex's team arrived at the figure by building business cases and then reading back the ROI.

**Did the spending survive budget trimming?**
It did. The return and the operational gains under it kept Cox investing even as other discretionary work was cut back. Eric Pace, Cox's Head of AI, recounted the conversation this way: "Every time we show up, we say, 'Yes, this sounds expensive, but look at the value it's producing.' And they say, 'Okay, keep going.'"

**Was there a gain in pace as well?**
According to Matthew Shorts, who runs infrastructure at Cox, there was. He contrasted traditional A/B testing, at a hundred tests a year, with a hundred or more a day, which he said was possible because changes could be made quicker and with less risk.